# Troubleshooting: an MCP task stays in `input_required` after `tasks/input_response` succeeds

**Applies to:** the persistent, Tasks-based workflow of MCP SEP-2322 (Multi Round-Trip Requests, Final, created 2026-02-03). The SEP preserves the design as accepted, and the current MCP specification is the authority on requirements.

**Symptom.** The client sent its answers with `tasks/input_response` and received a `JSONRPCResultResponse`, yet `tasks/get` continues to show `input_required`.

**Likely cause.** The answers were well-formed but left out something required. In this example the server had requested a field named `input`:

```json
"inputResponses": {
  "echo_input": {
    "action": "accept",
    "content": {
      "not_requested_parameter": "Information the server did not request."
    }
  }
}
```

The success response only acknowledges receipt. With required data absent, the server does not resume the task and leaves its status unchanged.

**Fix.** Treat the status as a fresh request for input. Whenever `tasks/get` reports `input_required`, which a server MAY do, the client MUST call `tasks/result`. The server MUST include `inputRequests` in that response while the task is in this state, and after an incomplete answer it holds a new request for the missing information. The client SHOULD build results for those requests and call `tasks/input_response` again.

**Why no error code appears.** The SEP's authors discussed a specific application-level error code for missing input and rejected it, because a client might lack the information to recover in every scenario. Having the server ask again through `InputRequiredResult`, the result type that requests more input, means that the client can always recover.